A platform engineer maintains an internal MCP server that only works on Macs. He distributes it through Claude Desktop's `managedMcpServers` list and would like it not to run on the Windows and Linux machines.

Claude Desktop v5.1231.0 (2026-11-10) made this possible. A local entry can leave out its own `command` when `platformOverrides`, the per-operating-system settings keyed `win32`, `darwin` and `linux`, gives a `command` for at least one system. The server then runs only on those systems, so he puts a `command` under `darwin` alone.

Older versions drop an entry that has no `command` of its own, and if every entry in the list is dropped, the app blocks plugins' MCP tools. He therefore updates all devices first. The alternative is giving the entry its own `command`, but with that the server runs on every system.